**If I install Bondery for Claude, what actually comes with it?**

Two kinds of things come with the Bondery plugin. The first is a connection, itself named Bondery, that connects to api.usebondery.com. The second is a set of six skills, which are the specific tasks the plugin handles: catch-up, get-to-know, onboarding, reach-out, remember and share-person. Roughly, catch-up and get-to-know prepare you for meeting one person, onboarding explains the plugin, reach-out tells you who to contact this week, remember saves information in Bondery, and share-person emails a contact card. Bondery's marketplace listing describes the whole package as a personal relationship manager (PRM).